Nothing is removed when the Claude API sends back more properties than the types in `@anthropic-ai/sdk` describe. Anthropic's TypeScript SDK neither strips those extra properties nor validates them, so they are still on the response object, unchecked, when your code receives it. What remains is to satisfy the TypeScript compiler, which doesn't know about them. There are two ways to do so: cast the response object to the required type, or use a `// @ts-expect-error` comment.